**Q: Added a server with `claude mcp add`, works fine in my terminal. Why is it missing when I set up a scheduled task?**

Servers added with `claude mcp add` are stored on your machine, not on your claude.ai account, so they don't appear in the connectors list for Claude Code cloud scheduled tasks (formerly routines, in research preview). That list holds your account's claude.ai integrations. You have two ways to make the server available:

- **As a connector:** add it at claude.ai/customize/connectors.
- **In the repository:** if the task has one repository, declare the server in a committed `.mcp.json`.

The `.mcp.json` route isn't available when the task runs as threads in a project. In that case, add the server as a connector.